**My Python code looks up the run for every `workflow_run.error` it receives. A reviewer says that will crash sometimes. Why would it?**

Your reviewer has a point. In Claude Managed Agents (beta) with dynamic workflows turned on, `workflow_run.error` covers two situations: an error of a workflow run, and a start that the server refused. When no run was created, `workflow_run_id` is `null`, which Python shows as `None`. Ruby gives `nil`, Java gives `Optional.empty()`, and Go gives `""`. Check for that value first, then read the event's `error` field for the details.

Ordering matters as well. A run that ends in error receives `workflow_run.error` before its `workflow_run.status_ended`, with the same error, so alerting on both would report one failure twice.